**Adobe CX Enterprise Coworker: An Overview**

Adobe CX Enterprise Coworker is a plugin in the Claude marketplace. Its listing is at claude.com/marketplace/plugins/adobe-marketing-agent, carries the tagline "Drive CX Workflows", and includes an "Add to Claude" link for adding the plugin. The address uses the name adobe-marketing-agent, while the product name shown on the page is Adobe CX Enterprise Coworker, shortened in the description to "Coworker".

The plugin is meant for marketers and business practitioners. These users work with it in natural language, and they can do three kinds of things that way across Adobe CX Enterprise: access insights, analyze customer experiences, and complete marketing tasks.

The listing also describes the benefits it claims for marketers. It says that Coworker helps them expedite and automate workflows, accelerate decision-making, and turn ideas into action. It attaches a specific point to these benefits: they come "without requiring deep product expertise." The claim, then, is that a marketer does not need to be an expert in the product to get this help.

A last claim concerns how the plugin was designed. In the listing's words, Coworker is "Built with enterprise governance and context," and it "delivers trusted assistance at scale." Both this statement and the statements about workflows and decision-making are the listing's own description of the product.